`/privacy-legal:use-case-triage [activity]` is the triage command of the Claude for Legal `privacy-legal` plugin. It classifies a new feature or processing activity as PROCEED, PIA REQUIRED, DPIA MANDATORY or STOP, where PIA means privacy impact assessment and DPIA means data protection impact assessment. The skill includes a policy conflict check and handoffs. Its output adds a conditions table, a lawful basis question and an offer to start the PIA in the same conversation.

```
/privacy-legal:use-case-triage "Marketing wants to use behavioral data for ad personalization"
```